The `inference_geo` keyword of `client.messages.create` in the Python SDK picks the geography for one call to Claude Platform on AWS. Passing `"us"` keeps inference in US data centers at a 1.1x pricing multiplier. Claude 4.6 and later models accept the parameter, while earlier models answer with a 400 error. This example uses Claude Opus 5.6 through the `AnthropicAWS` client:

```python
from anthropic import AnthropicAWS

client = AnthropicAWS()
message = client.messages.create(
    model="claude-opus-5-6",
    max_tokens=1024,
    inference_geo="us",
    messages=[{"role": "user", "content": "Hello!"}],
)
print(message)
```